Ingrid is drafting a novel and wants to compare how she leaned on Claude in spring with how she uses it now. The usage summary she read back then is no longer on screen, since the "Past month" view has moved on.

The summary is Claude's monthly recap, shown on the Reflect page for Free, Pro, Max, and Ultra accounts (not Team or Enterprise). For older ones, the place to look is the Claude data export. Saved recaps from earlier months are included in it, even though the Reflect page doesn't display them. Ingrid can run the export on the web or in Claude Desktop. A spring recap will only exist if she opened the page then, because Claude generates a recap only when it is opened. One that she deleted, or that a newer recap for the same months replaced, is left out.